**`/workspace` volumes on Docker Compose**

`/workspace` files from each session stay in a volume on the Docker host when self-hosted Claude Managed Agents runs on Docker Compose. They remain there until the stack removes that volume, and a stopped stack removes no volumes. Everyone in the host's `docker` group can read the files, including clones of private repositories.